Elena's company prepares isolated working copies of its codebase with an in-house script. When her TypeScript agent needs a separate copy to work in, she wants that script used, and she wants leftover resources cleared when the copy goes away.

The Claude Agent SDK's `WorktreeCreate` hook, a callback run on an agent event, fires when Claude Code needs a worktree. The hook creates the worktree instead of git and returns its path in `hookSpecificOutput.worktreePath`. Elena's callback runs the script and puts the resulting directory in that field.

Its partner, `WorktreeRemove`, fires when a worktree created by a `WorktreeCreate` hook is being removed, which is the moment to clean up workspace resources. She registers both by name in the `hooks` object of `options`. The two events are TypeScript-only, so the Python SDK can't register them.